**Progressive disclosure in Claude skills**

Progressive disclosure is the three-level system that Claude skills use to organize their content. A skill is a folder with a required `SKILL.md` file, and its levels are the YAML frontmatter first, the `SKILL.md` body second and linked files third. Anthropic's "Complete Guide to Building Skills for Claude" states the benefit in these words: "This progressive disclosure minimizes token usage while maintaining specialized expertise."